Reading his authorization server's logs, Wei wants to distinguish people who chose to use their Claude account from people who want the regular login form, so that each group goes to the right place.

With the beta Claude sign-in option for connectors, the signal is in Claude's authorization request. That request goes to the connector's authorization server and asks for access to the person's account. If the person selected "Continue with Claude" in Claude's "How do you want to sign in?" dialog box, the request has one more parameter:

```
idp_hint=claude
```

When Wei's server sees `idp_hint=claude`, it can show an optional page of its own and then sends its sign-in request to `auth.claude.com`. People who select "Use a different login", or who never see the dialog box, go through his usual login page.